Uploading a document once and then referring to it by ID is the job of the Claude Files API. A C# developer sends the document with `client.Files.Upload`, keeps the `FileMetadata` that comes back, and builds the Messages request around that object's `ID`. With `meta` holding the upload result, the document block looks like this:

```csharp
new DocumentBlockParam { Source = new FileDocumentSource { FileID = meta.ID } }
```

The property that receives the identifier is `FileDocumentSource.FileID`. This route needs Anthropic C# SDK 12.41.0 or later and sends no beta header. An ID stops working in messages after its file expires.